**Q: Our security team dislikes wildcards. Can we allow one fixed `claudemcpcontent.com` hostname for MCP Apps widgets?**

A single hostname won't cover it. In Claude Desktop on third-party (3P), every MCP Apps widget loads in a sandboxed iframe, and each one gets its own generated subdomain of `claudemcpcontent.com`. For that reason the perimeter firewall needs the wildcard entry `*.claudemcpcontent.com`.

Also add `assets.claude.ai`, the host that serves the fonts loaded by the widget iframes. Both entries are non-essential service hosts, so they apply while `disableNonessentialServices` is `false`. Allow them by hostname (SNI) for HTTPS on port 443; path-level rules aren't required.